Two administrators at a construction company, Rafael and Ingrid, edit the same Claude Tag setup minutes apart, and Rafael finds his value replaced by hers. On another setup, his request comes back with a 400.

Both results match the rules for three endpoints in Anthropic's beta organization API that change a Bundle, a Claude Tag configuration: Update Bundle, Update Bundle Plugins and Update Bundle Repositories.

```
POST /v1/organizations/claude_tag/bundles/{bundle_id}
POST /v1/organizations/claude_tag/bundles/{bundle_id}/plugins
POST /v1/organizations/claude_tag/bundles/{bundle_id}/repositories
```

On all three, the later of two updates wins, so Ingrid's value is the one that stands. Some Bundles are also managed in claude.ai, and an update of one of those through these endpoints returns 400. That is a cause Rafael should check for his refused request.